An MCP server whose hostname resolves to a private address takes two entries in the configuration of a self-hosted Claude Managed Agents server. First, the host must be in `mcp.allowed_hostnames`, which governs the MCP servers that can be contacted. Then, to let that name resolve to a private address, add it to `mcp.private_hostnames`. This second key can be set only in the YAML settings file, as no environment variable exists for it.